An architecture firm's tooling team finally got gVisor working and wants to close out the period when agents ran in ordinary containers. Several old sessions hold generated floor-plan exports that the designers haven't downloaded.

Changing the runtime in self-hosted Claude Managed Agents doesn't carry earlier sessions along. After a move from `runc` to gVisor or Kata, those sessions still run under `runc`, the standard container runtime, where agents' commands share the node's kernel.

Archiving is how the team ends them, and the order of steps matters. Archiving a session deletes its `/workspace` volume, so the floor-plan exports and any other needed files must be copied out first, and only then are the sessions archived. Listing the pods in the `cma` namespace that have the label `anthropic.com/role=sandbox`, along with their runtime class, shows which ones use `runc`.